When a ski-resort booking chatbot graduated from its experimental workspace to a permanent one, Mateo had a dozen local scripts that all passed `--profile other-ws` to the `ant` CLI, the command-line tool for the Claude API. Creating a saved sign-in under a new name would have meant editing every script.

An existing profile, which is what the CLI calls such a sign-in, can move to another workspace and keep its name. The move takes two commands:

```bash
ant profile set workspace_id wrkspc_01... --profile other-ws
ant auth login --profile other-ws
```

The first records the new workspace in the profile config. The second is required, because changing the setting alone leaves the existing token scoped to the old workspace. Because this sign-in names a profile, it also makes `other-ws` the active profile. Mateo runs `ant profile activate default` afterward to return to his everyday one.